# Prompt review: a contract redlining request to Claude

**Draft submitted:**

```
Here's our vendor contract. What should we change?
```

**Comment 1: no output format.** The draft doesn't say that the changes belong in the document. A redline is a copy of the contract with proposed changes marked on it, and the prompt should describe one: a new file that is an exact copy of the contract, track changes enabled, deletions in strikethrough red text, insertions in underlined colored text.

**Comment 2: no request for real comments.** Claude can write a script that inserts tracked changes and comments into the file programmatically. Asking for this yields an editable document where you see the exact wording changes, accept or reject each one, and pass the markup to your team. The prompt should request a margin comment or suggestion explaining the issue behind every edit.

**Comment 3: nothing about negotiating position.** Claude gives advice that fits your situation, instead of generic guidance, when it knows why the vendor values you, whether the deal is urgent, and what alternatives you have.

**Revised prompt:**

```
I'm reviewing a vendor services agreement. We're a Series B startup
with limited budget flexibility. The vendor wants us as a reference
customer, we don't need to sign this month, and we have one other offer.

Create a new file that is an exact copy of the contract with track
changes enabled. Show deletions as strikethrough red text and
insertions as underlined colored text. Use a script to add real margin
comments or suggestions explaining the issue behind each edit.
```

The revision also states the company's stage and budget limits, which helps Claude identify the terms that matter most to it.